`multiagent` is the Claude Managed Agents setting for a coordinator plus a roster of subagents, and Anthropic's launch-your-agent skill defaults to not using it: it always starts with a single agent. The skill turns to `multiagent` only for genuinely separable specializations (different tools, credentials or models per role), fan-out over many independent items, or an escalation tier. The limits are depth 1, at most 20 roster agents and at most 25 threads. The single most valuable subagent is built first, and the coordinator comes after at least one subagent works alone.